**`strictKnownMarketplaces` and `blockedMarketplaces` in Claude Desktop on 3P**

`strictKnownMarketplaces` and `blockedMarketplaces` let an administrator choose which plugin marketplaces users can add in Claude Desktop on third-party (3P), version 20.24353.0 or later. The administrator sets either key in the Enterprise Admin Console's JSON. Lists saved under these keys at an earlier time apply too, so they should be reviewed before the organization's devices update.